A release manager dispatched a long build command from Claude Code's agent view. Later the row was dead, and her attempts to restart it got nowhere.

Rows that run a shell command are handled differently from conversations when the terminal host process, which runs the row's terminal under the background service, dies. The row shows:

```text
terminal host process died — its output is gone; the command was not run again
```

From the shell, `claude attach` prints `This command's terminal host process died — its output is gone and the command was not run again`.

Pressing `Enter` or running `claude attach <id>` again restarts a failed conversation session, but neither restarts a shell-command row. Claude Code never reruns the command on its own. To repeat the build, she dispatches the command again.